A Claude usage bar that was partly full before December 21, 2026 at 11am PT is still partly full afterward, and a limit that was already reached lifts on its ordinary schedule. What changes on eligible plans is the rate: new usage counts at half weight against both the five-hour limit and the weekly limit. For verified Ultra accounts, which lack a five-hour limit, the halving affects the weekly one. This slower fill, with no automatic reset at the start, is how the Holiday 2026 usage promotion delivers its 2x.